**Comparison: Create Tools and Retrieval Tools in the OneSignal MCP Server**

The Claude marketplace listing for OneSignal says that the OneSignal MCP server gives AI agents direct access to OneSignal's customer engagement platform, letting them explore users, segments, messages, templates, and analytics. Many of its tool names start with a verb followed by an object, so the `create_` tools can be set beside the `get_`, `list_`, and `export_` tools that name the same object.

| Object | `create_` tools | `get_`, `list_`, `export_` tools |
|---|---|---|
| Users and identities | `create_user` | `get_user_identity`, `get_user_identity_by_subscription` |
| Subscriptions | `create_subscription` | `export_subscriptions_csv` |
| Segments | `create_segment` | `get_segment`, `list_segments` |
| Templates | `create_template` | `get_template` |
| Custom events | `create_custom_events` | `get_custom_events` |

Segments have the fullest set among these rows, with a create tool, a get tool, and a list tool. Templates and custom events each appear as a simple create and get pair.

Aliases show up in two `create_` names, `create_alias_by_subscription` and `create_or_update_alias`. The suffix `_by_subscription` occurs twice in the tool list, once on that alias tool and once on `get_user_identity_by_subscription`.

Several retrieval tools stand outside the table. Messages and apps are covered by `list_messages`, `list_apps`, and `get_app_channel_availability`. CSV export has a second tool besides the subscriptions one, named `export_audience_activity_csv`.